**Q: Using Resumable Messages. Refused request, want to retry on another model. Send `fallback_credit_token`?**

No. With Resumable Messages on the Claude API, use the resumption token to retry on another model. It provides the same credit that fallback credit does, so the retry is billed as if the conversation had been on the new model from the beginning.

Fallback credit is the beta Messages API feature (`fallback-credit-2026-07-01`) in which a refusal returns a token that discounts the retry, but the two mechanisms don't combine. A request with `resumption` turned on is not allowed to send `fallback_credit_token`. Its refusals also carry `null` in both `fallback_credit_token` and `fallback_has_prefill_claim`, so you would have no fallback credit token to send anyway.